`previous_id = None` is how hand-written Python code ends a message thread (beta, Claude Messages API) after a reply whose `stop_reason` is `"refusal"`. Clearing the saved response id means the next turn can't continue that thread. The early return skips the step that records the turn in your local history. On the following turn, omit or rephrase the refused messages; a pending `tool_use` still needs its `tool_result`.

```python
if reply.stop_reason == "refusal":
    previous_id = None
    return reply
```